**Tutorial: grow a console tracing script in three edits**

Start with an Anthropic Python SDK script that prints OpenTelemetry spans. The `provider` variable holds a tracer provider, which creates spans and gives them to an exporter.

```python
from anthropic import Anthropic
from opentelemetry import trace
from opentelemetry.sdk.trace import TracerProvider
from opentelemetry.sdk.trace.export import ConsoleSpanExporter, SimpleSpanProcessor

provider = TracerProvider()
provider.add_span_processor(SimpleSpanProcessor(ConsoleSpanExporter()))
trace.set_tracer_provider(provider)

client = Anthropic()
client.messages.create(
    model="claude-opus-5-6",
    max_tokens=1024,
    messages=[{"role": "user", "content": "Hello, Claude"}],
)
```

Run it and expect one `anthropic.messages.create` span on the console.

**Edit 1: record content.** Give the client a settings dict:

```python
client = Anthropic(
    open_telemetry={"tracer_provider": provider, "traces": {"content_mode": "content"}}
)
```

`tracer_provider` goes at the top level, and `content_mode` goes inside `traces`. With this argument present, every `ANTHROPIC_OPEN_TELEMETRY*` environment variable is overridden. Passing `False` in place of the dict would turn the client's spans off.

**Edit 2: label the conversation.** Make the request on a copy of the client:

```python
client.with_options(
    open_telemetry={**client.open_telemetry, "conversation_id": "conv_42"}
).messages.create(
    model="claude-opus-5-6",
    max_tokens=1024,
    messages=[{"role": "user", "content": "Hello, Claude"}],
)
```

The `**client.open_telemetry` part carries Edit 1's settings forward. It is required because `with_options()` substitutes the whole option. Both content modes export the ID, so leave personal data and secrets out of it.

**Edit 3: leave the console.** Replace `ConsoleSpanExporter` with an OTLP exporter aimed at your observability platform, following the Python exporters page of the OpenTelemetry docs. Those docs also have exporter pages for TypeScript, .NET, Go, PHP, Ruby and Rust, while Java's setup is on the SDK configuration page.